Every time stale tool results are cleared from a cached Claude API conversation, a cache write is charged. In Anthropic's issue-triage measurements, made on an earlier model that lacks preserved thinking, clearing added 73% to the cost of a 20-issue run and brought no change on the long run. The feature doing the clearing was context editing. If you use it, keep the number of clears low and make each one large, because the cache write is paid per clear.